# Prompt review: an on-call handoff request in Claude Cowork

**Submitted draft**

```
Summarize my on-call week.
```

**Review comments**

*It lists no inputs.* Pages, customer-support (CS) escalations and deploys are the three things that wake the next engineer up. A Claude Cowork handoff prompt should name all three so that nothing slips between systems.

*It asks for no fields.* Someone triaging at 2am needs each item's status, its cause and what to watch. Request those three explicitly and the brief arrives in that shape.

*It gives no destination.* Saving to the folder keeps a record, and posting to #oncall puts the brief where the next engineer will actually see it.

**Revised prompt**

```
Write the on-call handoff for my shift. Cover pages and incident channels from the last 7 days, CS escalations from #support-escalations, and production deploys. For each, note status (resolved, monitoring, still open), the one-line cause if known, and what the next on-call should watch. Write it to the on-call folder and post it to #oncall.
```

**Optional additions**

Appending "list any alert that fired more than 3 times so we can tune it" makes the handoff serve as an alert-hygiene backlog too. Appending "for anything still open, link the relevant runbook" leaves the incoming engineer one click from the fix.

**Check outside the prompt**

Confirm that the previous rotation's brief is in the working folder that Cowork points at. With that earlier version as context, items marked "monitoring" last time carry forward into the new brief and are not dropped.